**Is a rate-limited thread still alive?**

When a model request from a workflow run's thread in Claude Managed Agents (beta) is rate limited, or the model is overloaded, the thread hasn't necessarily failed. The server may still be retrying while the thread keeps working on its part of the agent-written workflow. The problem can show up on the thread's own stream as a `session.error`, typed `model_rate_limited_error` or `model_overloaded_error`. To tell the cases apart, `retrying` for a live thread and `exhausted` for a failed one, read the error's `retry_status.type`.